A hobbyist game developer tried out a friend's collection of Claude plugins and now wants the whole collection off his account, but he can't find a delete button on the individual plugin pages for the collection itself.

The collection is a plugin marketplace, and it is removed from the plugins page in claude.ai:

1. Go to claude.ai/customize/plugins, select **Add**, then **Manage marketplaces**.
2. Open the menu next to the marketplace and select **Remove**.
3. In the **Remove marketplace?** dialog, select **Remove** to confirm.

Before he confirms, he should read that dialog. It lists any plugins that get uninstalled together with the marketplace. These steps work for marketplaces he added; one whose menu reads **Managed by your administrator** can't be removed.